**Learning about storage failures before you fetch anything**

Some of an agent's outputs may fail to reach the file store of a self-hosted Claude Managed Agents server, and the session's events record those failures. The time to look is after waiting for the outputs to sync and ahead of listing and downloading files through the preview Files API. Send both `managed-agents-2026-04-01` and `self-hosted-files-2026-12-09` on the event list request, and filter it to the type `session.error`.